**Q: Quick check on the tables in S&P Global plugin tear sheets: the first data row is white and the second is the shaded one, correct?**

Correct. `createTable` in the plugin's tear-sheet skill alternates body-row fills between white and F2F2F2 and shades the odd-indexed rows. Since the index starts at 0, the first body row is white and the second is shaded. The fills use `ShadingType.CLEAR`. Each table spans 100% of the width, every cell has a single size-1 border in CCCCCC on all four sides, and cell margins are 40 at top and bottom and 80 at left and right:

```javascript
const cellMargins = { top: 40, bottom: 40, left: 80, right: 80 };
const fill = rowIdx % 2 === 1 ? COLORS.TABLE_ALT_ROW : "FFFFFF";
```